**`allowed_hosts` for a domain and everything under it**

`allowed_hosts` needs both the bare domain and the wildcard when a Claude Managed Agents (beta) agent uses a site and all its subdomains. In Python:

```python
"networking": {
    "type": "limited",
    "allowed_hosts": ["example.com", "*.example.com"],
},
```

In any other case, list exact hosts. With the wildcard alone and a web tool listing `example.com`, the session is created, because the creation check counts `example.com` as within `*.example.com`, but the tool returns nothing from `example.com` itself.